Halfway through building a firmware changelog assistant for a bicycle-computer maker, a Go engineer has listed GitHub's server on her agent and left the tools list empty. She wants the agent to have what that server offers.

Claude Managed Agents (the `client.Beta` part of the Go SDK) uses a second entry for this. `MCPServers` declares the MCP server, a remote provider of tools. An MCP toolset in the agent's `Tools` slice, of type `[]anthropic.BetaAgentNewParamsToolUnion`, gives the agent that server's tools. The link between them is the name: `MCPServerName` refers to the `Name` of a declared server.

```go
MCPServers: []anthropic.BetaManagedAgentsURLMCPServerParams{{
    Name: "github",
    URL:  "https://api.githubcopilot.com/mcp/",
}},
Tools: []anthropic.BetaAgentNewParamsToolUnion{
    {
        OfMCPToolset: &anthropic.BetaManagedAgentsMCPToolsetParams{
            MCPServerName: "github",
        },
    },
},
```

Both fields sit in the `anthropic.BetaAgentNewParams` passed to `client.Beta.Agents.New`. The GitHub credential stays out of them and goes in a vault that the session attaches.